**My MCP server has thousands of project files. Do I really have to list every single URI, or can I expose a pattern?**

You can expose a pattern. In the Model Context Protocol (MCP) specification version 2026-07-28, the feature for this is the resource template, which lets a server offer parameterized resources. A template is written as a URI template in the format defined by RFC 6570. For files in a project directory, the template could be `file:///{path}`, where `{path}` is the argument that gets filled in to construct a specific resource URI. Template arguments may also be auto-completed through the MCP completion API, which helps a user find a valid value for `path` without knowing it in advance.